**Q: Ran a claude-tag-plugins script on my laptop. Got a 401. Why?**

The scripts bundled in the `anthropics/claude-tag-plugins` repository send this header:

```
Authorization: Bearer ${TOKEN}
```

They are written for a runtime that injects credentials into outbound requests. Outside that runtime, for example in local development or in CI without secrets configured, the token variable is either unset or holds a placeholder, so the request is rejected with `401`. Don't fix it by writing a real token into the repository. The README says never to commit real credentials and to configure them through your runtime's secret injection mechanism instead.